`GET /v1/files/{file_id}/content` is the Files API endpoint that retrieves a file created by Claude's code execution tool, which runs code in a sandboxed container. The CLI and each SDK expose the endpoint under a download name:

| Client | Call |
| --- | --- |
| CLI | `ant files download` |
| Python, TypeScript, Ruby | `client.files.download()` |
| C#, Go | `client.Files.Download()` |
| Java, Rust | `client.files().download()` |
| PHP | `$client->files->download()` |